**Timeline of a Zoom Video SDK for Web Session**

A custom browser session built on the Zoom Video SDK for Web moves through stages in a set order, as laid out by the `video-sdk/web` skill in the partner-built Zoom plugin for Claude.

**Before initialization.** The app checks the browser. `ZoomVideo.checkSystemRequirements()` returns `audio`, `video` and `screen` compatibility values, and `ZoomVideo.checkFeatureRequirements()` returns `supportFeatures` and `unSupportFeatures`.

**Client setup.** `const client = ZoomVideo.createClient()` gives the singleton client, the same instance on every call. It is initialized with `await client.init('en-US', 'Global', { patchJsMedia: true })`.

**Before joining (optional).** An app that needs fewer failed starts can run the Zoom Probe SDK, which diagnoses browser, device and network readiness. The results are evaluated under a policy of `allow`, `warn` or `block`, and the join proceeds only when that policy allows it.

**Joining.** The app calls `await client.join(topic, signature, userName, password)`.

**Starting media.** After the join completes, `const stream = client.getMediaStream()` obtains the media stream. Then come `await stream.startVideo()` and `await stream.startAudio()`, and finally the video is attached to the DOM.

**Throughout the session.** Beyond joining, leaving and controlling the camera and microphone, the library provides screen and browser-tab sharing, in-session chat and a command channel for custom messages. It can record to Zoom cloud, stream live to RTMP endpoints and transcribe speech to text in real time. Subsessions supply breakout rooms, a whiteboard supports collaboration, and virtual backgrounds can blur the background or replace it with a custom image.